**Q: Our computers' managed settings restrict Claude Code with `allowedProviders`. What has to change for an Enterprise Admin Console connection that uses a gateway?**

The list must include the console's provider. For a gateway, add `customEndpoint` to the list, and set `ANTHROPIC_BASE_URL` in the managed `env` to your **Gateway base URL**, with a lower-case host and no trailing slash:

```json
{
  "allowedProviders": ["customEndpoint"],
  "env": {
    "ANTHROPIC_BASE_URL": "https://gateway.example.com"
  }
}
```

For a cloud provider, add that provider to the list. If its base URL isn't the provider's own service address, add `customEndpoint` as well, and set that exact address in the managed `env`, for example as `ANTHROPIC_BEDROCK_BASE_URL`.